**Sending the audit trail of Google file sessions to your own collector**

To receive prompts, tool inputs, and tool outputs from Claude sessions in Docs, Sheets, and Slides, a Claude admin sets up a custom OpenTelemetry collector for Office agents under Organization settings. With that collector in place, each session's full audit trail is delivered to it. The capability is called OpenTelemetry audit export, and this Enterprise security control works with the Claude for Google Workspace beta.